**Q: If I crank effort all the way up in the Claude API, am I guaranteed a thinking block on every request? I'm writing tests that assert one exists.**

That assertion isn't safe. On models that support the effort parameter, such as Claude Opus 5.6, higher levels make Claude quicker to think and lead to longer thinking, but they don't force it each time. In a tool-use loop, where your code returns tool results and calls the API again, a follow-up request that only processes those results can skip thinking at any effort level.

Lower levels add a second case: Claude can answer simpler problems with no thinking at all. Write your tests and parsing code so that a response without a thinking block counts as normal.